**Reporting rules for MCP interest groups**

Interest groups in the Model Context Protocol (MCP) project exist to identify and discuss a problem, and they have no reporting requirement. This sets them apart from working groups, which post an update every quarter. An interest group still has some upkeep to do: it should keep its charter and its member list current.